**Token storage for managed MCP servers in Claude Desktop**

OAuth tokens for managed MCP servers live on the user's device. Claude Desktop encrypts them with the operating system's secure storage and refreshes them in the background before they expire. Three situations lead to memory-only storage, which means a new sign-in every time the app starts:

- Linux without an unlocked keyring, in version 20.10192.0 or later
- a Mac whose keychain can't be opened, in version 20.12914.0 or later
- Windows while secure storage isn't available, in version 20.12914.0 or later